**Q: macOS, Claude Code sandbox, MITM proxy on the network. How do I get `gh` and `terraform` to verify TLS?**

Set `sandbox.enableWeakerNetworkIsolation`. It lets `gh`, `gcloud`, and `terraform` verify TLS behind a MITM (man-in-the-middle) proxy while they run inside the sandbox, which is the Claude Code feature that isolates Bash commands from your filesystem and network. The key addresses this situation on macOS.

Note that it sits directly under `sandbox`, not under `sandbox.network`. Claude Code accepts it in any settings file: user (`~/.claude/settings.json`), project (`.claude/settings.json`), local (`.claude/settings.local.json`), or managed.